**`Duplicatearole` and `Deleteroleprivileges`**

`Duplicatearole` and `Deleteroleprivileges` are two operation IDs in the Roles tag of the Zoom Contact Center API. `Duplicatearole` duplicates a role and uses POST on a path without a `{roleId}` segment. `Deleteroleprivileges` deletes role privileges and uses DELETE on a path that includes the role's ID. The partner-built Zoom plugin in anthropics/knowledge-work-plugins lists them as follows:

```
POST   /contact_center/roles/duplicate
DELETE /contact_center/roles/{roleId}/privileges
```